**Keeping ERP pulls limited to one plant**

Every data pull from a plant's ERP has to be narrowed to that plant's subsidiary, locations and parts. A visible pattern is only grounds for a proposal, such as *"10 items start `PN-`; are those your parts?"*, and the user must confirm it. Parts can be identified by item class, prefix or list, and locations by name or ID. The subsidiary is needed only when the account has several. Claude for Manufacturing's `onboarding` skill records these three answers for `data-consolidate`, which is told to flag *scope not set* as a gap, not invent a scope, when they are absent.